Claude for Foundation Models, the beta Swift package for using Claude in Apple's Foundation Models framework, bills usage to the developer's Anthropic account. The rates are standard Claude API pricing. For that reason, the developer's organization must have either an available credit balance or an active billing method.